**I assumed the Stop hook would hold the session open until the push succeeded, but the turn ended and my branch isn't on the remote. Why?**

The reference `Stop` hook for Claude Code self-hosted environments (public beta on Team and Enterprise plans) doesn't enforce a successful push. The script, `stop-hook-nudge.sh`, runs when Claude finishes responding and prompts Claude to commit and push at most once per turn. If that commit or push fails, the turn still ends. To find the cause, open the session, look for the error that git printed, and fix what it names. The commit and push depend on setup outside the hook: a git identity (`user.name` and `user.email`, or a runner started with `--configure-git`) and push credentials.